The message `this server runs no workflows` appears in a `400` error from a self-hosted Claude Managed Agents server on which dynamic workflows (beta) are turned off. You see it when you try to create an agent with this multiagent configuration:

```json
{ "type": "multiagent_20261001", "workflows": { "type": "enabled" } }
```

Getting this error is the check that the shutoff has taken effect.